**Code review: a Google Cloud federation rule that trusts too much**

*Change under review:* a Cloud Run service will call the Claude API through Workload Identity Federation, exchanging its Google-signed identity token for an Anthropic access token. The author proposes a federation rule (the Anthropic resource that states which tokens are accepted). Its `match` block uses a `subject_prefix` made of the first digits of the service account ID followed by `*`, and it pins no audience.

**Blocking: remove the wildcard prefix.** For Google tokens, `sub` is the service account's numeric unique ID. It is opaque and lacks any stable prefix, so those digits do not describe a group of accounts that we own. With the trailing `*`, the rule would match arbitrary service accounts in every Google Cloud project, and any one of them could get a federated Anthropic token. Please set the whole ID in `claims.sub`.

**Blocking: pin `audience`.** The service requests its token with this call:

```text
GET http://metadata.google.internal/computeMetadata/v1/instance/service-accounts/default/identity?audience=https://api.anthropic.com&format=full
Metadata-Flavor: Google
```

The rule should carry precisely that value, `https://api.anthropic.com`. With it pinned, a token that was issued for some other consumer is rejected.

**Suggested replacement:**

```json
"match": {
  "audience": "https://api.anthropic.com",
  "claims": {
    "sub": "104892101234567890123",
    "email": "inference-worker@my-project.iam.gserviceaccount.com"
  }
}
```

This version also pins `email`. The standard for approval is that `match` is as tight as the use case allows, which for this Cloud Run service means an exact `sub`, a pinned `email` and a pinned `audience`.